**I launched Claude Code with a deny rule on the command line, and now my split-pane teammate won't start. What does the rule have to do with it?**

A split-pane teammate in an agent team receives the lead's command-line deny rules on its own command line. Claude Code passes them along, and it stops when the teammate would read one of those rules differently. The teammate isn't started, and you see:

```text
The deny rule "<rule>" cannot be handed to a teammate intact, so the teammate was not started. Remove that rule or move it to permissions.deny in settings, then try again.
```

The message names the rule and offers two routes: remove it, or move it to `permissions.deny` in settings. You can also set **Teammate mode** to `in-process` in the lead's `/config`.